A person may open a prefilled Claude Code link in the Claude app for iOS or Android and find their own default model instead of the one the link named. Their organization may set the model for them, or the linked model may not be selectable in their model picker. It may also support the Auto permission mode when their default doesn't. Certain Android accounts have one more cause, a linked model without Auto mode support. In each situation the app disregards the `model` parameter on `https://claude.ai/code/new`, as in `https://claude.ai/code/new?model=claude-sonnet-5-5`.